# Questions and answers: how different session threads end

These answers concern Claude Managed Agents (beta, header `managed-agents-2026-04-01`), where each agent in a multiagent session works in a session thread. Lifecycle events for those threads appear on the primary thread, the stream at `/v1/sessions/{session_id}/events/stream`.

**Does `session.thread_status_terminated` always mean something broke?**
No. It means the thread has terminated and will accept no further input. An unrecoverable error is one cause and archiving is another. For an advisor thread, it is simply what happens when the consultation ends.

**How can a client tell that events belong to an advisor consultation?**
Look for the reserved name `anthropic.advisor`. Consultations emit the same thread events as other threads, so the event types give nothing away. The name is in `agent_name` on thread lifecycle events, and in `from_agent_name` on the event that delivers the advice.

**What signals that a workflow run's thread has finished?**
A workflow run is the server executing a program that the primary thread's agent wrote. For each of its threads, the sign of completion is the `session.thread_status_terminated` event on the primary thread's stream.

**Where is the result that such a thread returned?**
It is not in the events. The thread returns its result to the workflow, and no event records it.

**Should a client archive a run's threads when they finish?**
There is no need, since the server handles that archiving itself. While the run remains open, a client is unable to archive those threads at all.